Owen, a DevOps engineer, is ready to publish the agent runner to Cloudflare, but one required secret seems impossible to supply: he cannot register a webhook until he has a URL.

The Cloudflare Worker demo in anthropics/claude-quickstarts solves this with a placeholder. Owen installs dependencies, puts the environment's `env_...` ID into `wrangler.toml` as `ANTHROPIC_ENVIRONMENT_ID`, sets two secrets, and deploys:

```sh
cd cloudflare-worker
npm install
npx wrangler secret put ANTHROPIC_ENVIRONMENT_KEY
npx wrangler secret put ANTHROPIC_WEBHOOK_SECRET
npx wrangler deploy
```

`ANTHROPIC_ENVIRONMENT_KEY` takes the key minted in the Console for the self-hosted environment. `ANTHROPIC_WEBHOOK_SECRET` can be any placeholder at first. The deploy prints the Worker's address, `https://self-hosted-sandbox-worker.<you>.workers.dev`. With that URL, Owen registers the webhook in the Console and later replaces the placeholder with the real secret.